The Zoom plugin's Meeting SDK Electron runbook, found in Anthropic's knowledge-work-plugins repository, devotes its second step to confirming required credentials. It lists the Meeting SDK app credentials, meaning the Client ID and Secret; a Meeting SDK signature/JWT generated on the backend; and the meeting identifiers, `meetingNumber` and password. It adds a ZAK, the credential used for host start flows, which is included when needed.